**Some of my latency changes never touched the eval: one was timed on a lone Claude API call, another estimated from logs. Are they finished?**

Not yet. Both routes show seconds only and tell you nothing about quality. In a measured latency search, which weighs many changes on an eval, each such change still has to meet the eval once. That happens either inside a combination (a set of changes switched on together) or in the later step that removes each kept change once. Your two cases differ in one way: changes sized from logs aren't crossed into the combinations, so the log-estimated change meets the eval in that later step, whose passes also add once each change that hasn't yet met it.